A telecom support bot starts each chat on an inexpensive model and hands hard billing disputes to a different one. At the handoff, a home-made dispatcher trims the chat to the last two messages to save tokens. The developer is putting Claude Haiku 5.5 into the first slot in place of Claude Haiku 4.5.

This dispatcher is a router, a component that moves a conversation between models. A fallback that retries on another model does the same thing. When migrating Messages API code to Claude Haiku 5.5, either one should keep sending the conversation's whole history, so the trimming step has to go and the full `messages` list is passed along.

The developer should also know that some model switches drop the conversation's reasoning. Model switches are therefore an item to check during migration, which here covers each path into and out of `claude-haiku-5-5`.